**Status Reporting with Claude in Claude.ai**

Project status rarely lives in one place. A decision is made in an email thread, a delay is mentioned in a chat channel, and the reason for the delay appears only in someone's meeting notes. The person writing the status report usually sifts through each of these tools by hand, hunting for updates and decisions. Claude in Claude.ai reduces that work from hours to minutes.

Claude queries several data sources at once, including emails, Slack channels, meeting notes and project tools. It extracts information from their different formats and consolidates it into one tracker that answers three questions: who is working on what, what is blocked, and where things stand.

Connectors and integrations make this possible. They link Claude to a user's tools, so that Claude reads those tools directly as live data sources instead of depending on whatever snippets the user pastes into the chat.

The tracker can be an Excel file, and a user can ask Claude to build four features into it:

- Visual status indicators
- Cell comments that carry context from the original sources and appear when the reader hovers over a cell
- Dropdown menus for status and priority, which make updates easy
- Data bars that show progress visually

Reports that recur suit a custom Skill, which embeds all the steps involved in producing the report. After the Skill is created, it works anywhere in Claude. Referencing its name or description triggers Claude to run the workflow automatically.